Tomás builds an internal dashboard, and it shows exactly 20 rows for a Claude Tag Bundle that his colleagues say holds around 60 credentials. He suspects a bug in his table component.

The cause is the page size. The Claude API's beta List Bundle Credentials endpoint has an optional `limit` query parameter that sets the number of items per page. It accepts values between 1 and 100 and defaults to 20 when omitted. Raising it lets all 60 fit in one response:

```bash
curl "https://api.anthropic.com/v1/organizations/claude_tag/bundles/$BUNDLE_ID/credentials?limit=100" \
    -H 'anthropic-version: 2026-10-21' \
    -H 'anthropic-beta: experimental-claude-tag-2026-10-21' \
    -H "Authorization: Bearer $ANTHROPIC_API_KEY"
```

The maximum is 100. A Bundle with more credentials than that needs further requests, made by passing the response's `next_page` cursor as the `page` query parameter.